Two identifiers are copied out of the Claude Console when a Claude Managed Agents agent is ready for a code base: the agent ID and the environment ID. Application code references both when creating sessions. An agent ID looks like `agent_01J8XkN5uT3vHpLqRfWdY2`, and an environment ID looks like `env_01K2mPsT7hNwR4jXuLvCqD8`. The step comes once the agent works as expected in Console. Managed Agents is in beta.